**Write scopes in the `scope` field**

The `scope` field of the local Microsoft 365 connector's `managedMcpServers` entry decides whether Claude in Claude Desktop can change anything in Microsoft 365. With only read scopes granted, the connector is read-only. An administrator enables actions by adding write scopes to `scope` and consenting them on the app registration. Each write tool appears only when its scope is in that list, so some write scopes expose only the matching tools, and taking the write scopes out of the list makes the connector read-only again.